**Flashcards: reading enforcement data on user profiles**

Background for the deck: Anthropic can open an enforcement action, meaning a restriction or a ban, on a Claude Platform user profile. The profile reports this in `enforcement_status` (`unrestricted`, `restricted`, or `banned`) and in the `enforcement_actions` list of open actions. Anthropic can add new values to these fields.

**Card 1.** *`enforcement_status` holds a string that your code has never seen. How do you handle it?*
Handle it as `restricted`. It should not be mapped to `unrestricted` or to `banned`.

**Card 2.** *An entry in `enforcement_actions` has an unfamiliar `type`.*
Treat the entry as a `restriction`.

**Card 3.** *An entry's `reason` isn't one of the known reasons.*
Use `unspecified` in its place.

**Card 4.** *An entry's `action` field contains a value that you don't recognize.*
Treat it as `null`.

**Card 5.** *A profile's `updated_at` hasn't moved since yesterday. Can you conclude that no restriction or ban opened or ended?*
No. Changes to `enforcement_status` and `enforcement_actions` don't reliably update that timestamp.

**Card 6.** *What do you compare instead of `updated_at`?*
List the user profiles at regular intervals, and compare `enforcement_status` and `enforcement_actions` with the values from the previous run.

**Card 7.** *On Claude Platform on AWS, a profile shows `unrestricted` and an empty `enforcement_actions`. Is it free of open actions?*
You can't tell. On that platform a profile may show an open action, or it may look clear while one is open, so the enforcement fields shouldn't be relied on there.